Three tickets reach Devon, an Owner of a hospital's HIPAA-ready Claude Enterprise organization, the week after the HIPAA configuration was applied to Claude Code (local mode) and Claude Cowork (local mode). One engineer is missing the skills bundled with Claude Code, another cannot use a skill she uploaded, and a third cannot reach the company's plugin catalog.

All three tickets share one cause, a single setting named Skills. An Owner turns it on or off in Organization settings > Plugins & skills, in the "Policy" tab. It governs skills that ship with Claude Code, skills in a member's Claude account (whether the member uploaded them or the organization provided them), and the organization plugin marketplace. Each stays off until Skills is on. Devon should weigh one point first: Anthropic's Business Associate Agreement (BAA) covers none of the three.